`pdftotext`, the poppler-utils command-line tool, is the fastest option for plain text extraction from a PDF, according to the pdf skill's REFERENCE.md in Anthropic's anthropics/skills repository. The same set of performance tips assigns the Python library pdfplumber to structured data and tables. It also carries one warning, which is limited to very large documents: `pypdf.extract_text()` should be avoided for them.